"It went through, so it must be allowed," argues a developer at a fertility clinic after trying a new feature with dummy data in a HIPAA-enabled Claude API organization.

A successful request isn't proof of coverage. The API does return a `400` naming ineligible features that it refuses, but that error can't be relied on to catch everything uncovered. The signed Business Associate Agreement (BAA) is the official source of truth.

Before sending protected health information (PHI) through the feature, the developer should check:

* the signed BAA
* the HIPAA Implementation Guide at `trust.anthropic.com/resources`, for covered features and configuration requirements
* the feature eligibility table, which shows HIPAA eligibility for each listed feature
* the PHI handling guidelines, for limits on where PHI can appear

One such limit affects structured outputs and tools with `strict: true`: PHI must stay out of JSON schema definitions.